**Can I use Claude API message threads without the SDK's thread helper? My service builds its own HTTP requests.**

Yes. Message threads, a beta feature, keep a conversation on the server for a short time so that later turns carry only new messages. The helper is a convenience, and you can drive a thread by hand with cURL, the CLI, or an ordinary SDK request.

Two things are needed. First, add the `thread` field to each Messages API request yourself: `{"type": "create"}` on the first turn, then `{"type": "continue", "previous_message_id": "<previous id>"}` afterward. Second, send the `message-threads-2026-08-12` beta header on every request of the thread, continue requests included. In the Python SDK, that means passing `betas=["message-threads-2026-08-12"]` to each `client.beta.messages.create` call.